**`file_upload` sets files directly on the input element**

`file_upload` fills an `<input type="file">` element with files directly, which works more reliably than steering a native file chooser. It is an optional, disabled-by-default member of the browser use tool (`browser_toolset_20260801`) on the Claude API. Enabling it carries a requirement for your executor, the code that performs browser calls. The executor must resolve each path, following symlinks and `..` segments, and it must accept nothing located outside a dedicated, allowlisted upload directory. That directory should hold only files meant for the task.